Freelance translators at a localization agency sign in to Claude with their personal email addresses. A roster script that watches the Compliance API Activity Feed for account deletions stopped seeing any from them in mid-November, though staff deletions still arrive.

The cause is a change of November 13, 2026. From that date the feed recorded activities that belong to a member's account only when the member's email address was on a domain that the parent organization had verified. Such activities include sign-outs, account deletions, and sign-ins by email link or social login.

To record them for members on another domain, the parent organization verifies that domain. Verifying a domain can affect SSO, so the agency should check that effect first. Earlier entries stayed in the feed, and SSO sign-ins were recorded as before.